**Q: I click Always allow for one of our company's MCP tools in a Code session over SSH, and next session Claude asks again. My teammate's choice sticks. Why?**

The SSH client is the likely difference. In Claude Desktop on 3P, version 20.10192.0 or later, **Always allow** for a tool of a server in `managedMcpServers` (the MCP servers your administrator supplies) is kept for later sessions on that SSH host only if the connection uses the device's OpenSSH client. Over the app's built-in SSH client, the approval lasts only for the session. This rule covers tools other than a built-in connector's write tools.

Claude also asks again if the administrator changes how the server's entry connects, such as its address.